**I assumed Claude was only good for paragraphs and code. A colleague says it handles animated presentations too. True, and how would I ask?**

Your colleague is right. Claude's latest models, including Claude 4.6 and later, create presentations, animations and visual documents with strong instruction following. The first attempt is usually usable, though "usually" is not a guarantee.

For best results, ask for the design qualities you want instead of naming only a subject. This sample prompt does that:

```text
Create a professional presentation on [topic]. Include thoughtful design elements,
visual hierarchy, and engaging animations where appropriate.
```

Replace `[topic]` with your subject, for example a quarterly roadmap. The second sentence requests design elements, visual hierarchy and animation, and "where appropriate" leaves room to omit animation that doesn't fit.